**Why a late elicitation answer had no effect**

Suppose a person finally responds to an MCP server's sign-in or consent request in a beta Managed Agents session on Amazon Bedrock, yet the tool call has already closed with an error result and the reply is ignored. One cause is that the thread holding the `agent.mcp_elicitation` was interrupted first. Once that happens, the service applies no answer to the elicitation. The event responsible for ending the call this way is `user.interrupt`.